A billion or so people use Excel and two billion use spreadsheets, by the estimate of Nico Christie of Fundamental Research Labs, as quoted in an Anthropic case study. Christie tied those figures to a mission "to give the feeling we get when using Claude to a billion spreadsheet users around the world." That mission belongs to Shortcut, the lab's AI-powered spreadsheet tool.